**`apiKeyHelper` and credential rotation for a Claude Code gateway**

`apiKeyHelper` is a Claude Code setting naming a command that supplies a developer's key, and behind an LLM gateway it handles per-developer rotation without redistributing settings:

```json
{
  "env": {
    "ANTHROPIC_BASE_URL": "https://llm-gateway.example.com"
  },
  "apiKeyHelper": "/usr/local/bin/get-gateway-key"
}
```

Developer keys themselves rotate at the gateway. The provider credential that the gateway forwards with is separate and should be rotated on its own schedule. When credentials expire or need rotation and the gateway hasn't kept up, all developer requests start failing with `401` from the upstream.